Set `eager_input_streaming` to `true` on individual user-defined tools when a Claude Sonnet 5.6 request includes the `computer_toolset_20260801` computer use toolset. The setting stands in for the `fine-grained-tool-streaming-2025-05-14` beta header, which causes a 400 error when it accompanies the toolset. It belongs on each user-defined tool that needs it. In Python, with `weather_tool` as an existing user-defined tool definition:

```python
weather_tool = {**weather_tool, "eager_input_streaming": True}
```